**A teammate sent me a session ID, and the server acts like it doesn't exist** *Self-hosted Claude Managed Agents with single sign-on. We're both `developer`. I copied the ID twice to be sure.*

The ID can be perfectly valid. Callers with the `developer` or `user` role see and change only the agents, skills, sessions, vaults, and memory stores that they created. Another caller's resource is left out of your lists, and a request for its ID is answered exactly as an unknown ID would be.

Your teammate can't grant you access either, since these roles can't share a resource with another caller or a group. Only `admin` and the server API key see and change everything. Resources created with the server API key before single sign-on was turned on are hidden from you in the same way.